# Quick reference: images in Claude Code

## Adding an image

| Method | What to do |
| :- | :- |
| Drag and drop | Drop the image into the Claude Code window. |
| Paste | Copy the image, then press `Ctrl+V` in the CLI. On Windows and WSL, `Alt+V` pastes it. |
| Path | Write the location in your prompt: "Analyze this image: /path/to/your/image.png". |

A single conversation can hold more than one image.

## What to ask

Analysis works on diagrams, screenshots, mockups and other images. Reach for one when describing the thing in text would be unclear or cumbersome.

To have the image itself examined:

```text
Describe the UI elements in this screenshot
```

To supply it as context for a problem:

```text
Here's a screenshot of the error. What's causing it?
```

```text
This is our current database schema. How should we modify it for the new feature?
```

To get code from visual content:

```text
Generate CSS to match this design mockup
```

```text
What HTML structure would recreate this component?
```

## Opening an image that Claude mentions

Claude may refer to an image with a link such as `[Image #1]`. That link opens the picture in your default viewer:

| Platform | Action |
| :- | :- |
| Mac | `Cmd+Click` |
| Windows/Linux | `Ctrl+Click` |